A hotel concierge chatbot that worked yesterday now gets a 400 error on its Claude Messages API calls, though nobody changed the request code. The error carries this code:

```
cmek_key_disabled
```

The cause is the workspace's customer-managed encryption key (CMEK), a key kept in the company's own key management service (KMS). While that key is disabled, Messages API requests in a workspace that uses it return a 400 error with the code `cmek_key_disabled`. Disabling can take up to 1 hour to apply, so the developer should look for a KMS change made somewhat before the errors began.

The fix is to re-enable the key in the KMS, which brings back access to the data it protects. Requests that failed in the meantime aren't retried, so the chatbot must resend any that still matter.